**Connecting Claude Desktop to SAP, Oracle or a private API**

On-premises systems like SAP, Oracle and a company's custom applications are within reach of Claude Desktop, and so are private databases and APIs, which can be queried with no VPN configuration. The connection is made by a Model Context Protocol (MCP) server that runs on the user's own machine. That server is installed in Claude Desktop as a package known as a desktop extension.